**Is there something like `tail -f` for a Claude Managed Agents session? Polling feels wrong.**

Yes: stream the session's events. In the Python SDK, `client.beta.sessions.events.stream(session.id)` is a context manager that you iterate to get real-time updates as the agent works:

```python
with client.beta.sessions.events.stream(session.id) as stream:
    for event in stream:
        print(event.type)
```

The stream starts from the moment it opens. Events that the session emitted earlier never show up on it, so attaching to a session that is already busy shows you only what happens next. For earlier activity, list the history with `client.beta.sessions.events.list(session.id)`. The feature is in beta, under the `managed-agents-2026-04-01` header.